Nobody has to ask for a workflow run, the background execution of an agent-written script that starts many agents, for one to begin on a self-hosted Claude Managed Agents server. Dynamic workflows, the beta feature behind these runs, are enabled on the server by default. To tell whether an agent has them, check its definition: they are present when the multiagent type is `multiagent_20261001` and the definition doesn't disable them.